Which caching instructions need repeating on later turns of a Claude API message thread (beta)? Cache breakpoints attached to the system prompt or the tool definitions do not. They go out a single time, on the create request, since continue requests must omit `system` and `tools`. The request-wide setting does repeat, and its value must match the create request's on each turn. Caching from that setting begins only once the conversation plus `system` and `tools` is as long as the minimum cacheable length. That request-wide setting is the top-level `cache_control` field.